**User profiles on cloud platforms**

User profiles, the opaque IDs that a platform building on Claude assigns to its end customers, work on AWS, Google Cloud and Microsoft Foundry. Setup and support differ by cloud platform and by model. In some cases the cloud account has to be linked to the Claude organization. Anthropic's guide "Use user profiles on a cloud platform" should be read before creating the first profile.